**Q: Which MCP method actually fetches a resource, and which one gives me autocomplete for template fields?**

To fetch, use `resources/read`. This Model Context Protocol (MCP) method retrieves a resource's contents and returns the resource data together with metadata. You pass the resource's URI, such as `calendar://events/2027-06`.

For autocomplete, use `completion/complete`, which suggests parameter values and returns an array of suggested values. Servers that declare the `completions` capability can offer these suggestions for the parameters of a resource template, meaning a parameterized URI. With `weather://forecast/{city}/{date}`, typing "Par" for `city` might bring back "Paris" or "Park City". After the parameters are filled in, `resources/read` retrieves the data at the resulting URI.